**Waiting for Mythos in a cloud account**

A security team that uses Claude through a cloud provider should expect a delay of roughly five business days between its Cyber Verification Program approval and model access. Teams with a committed Anthropic contract also receive a short form from their account team. They fill it in first and afterwards accept the private offer in the cloud marketplace. Until both steps are finished, Anthropic does not provision Claude Mythos for such a customer.